The metrics-review skill, part of Anthropic's product-management plugin in the GitHub repository anthropics/knowledge-work-plugins, defines the two halves of an OKR (Objectives and Key Results). An Objective is a qualitative, aspirational goal describing what a team wants to achieve. It should be inspiring and memorable, bound to a quarter or a year, and directional rather than tied to a specific metric. Key Results are the quantitative side: specific, measurable, time-bound measures with a clear target that tell the team whether the Objective was achieved.